**Draining status and unchecked saves**

**Draining** is the status of a customer-owned Amazon S3 bucket that a workspace used for Enterprise Frontier Safeguards (EFS, beta) and that none uses now. Anthropic skips the check of such a bucket before a save in two cases: on Claude Platform on AWS, and when the bucket's IAM roles have fixed names. The selection can then be saved although Anthropic has no way to write to the bucket. If the roles have been removed, wait until they exist again before selecting it.